Screenshots of permission screens are flying around a chat thread at an appliance-repair agency, where two support bots for different clients each fail their encryption-key check. One client's key lives in AWS, the other's in Google Cloud, and nobody agrees on what Anthropic has actually been allowed to do.

For customer-managed encryption keys (CMEK) on Claude Platform, one command per provider settles it. This prints an AWS KMS key policy, where Anthropic's access has to appear:

```bash
aws kms get-key-policy \
  --region <REGION> \
  --key-id <KEY_ARN> \
  --policy-name default
```

This checks the grant on a Google Cloud KMS key:

```bash
gcloud kms keys get-iam-policy <your-key-name> \
  --project=<your-project-id> \
  --location=<region> \
  --keyring=<your-keyring-name>
```

The AWS command takes the region and the key's ARN. The Google Cloud command takes the key name, project, location and keyring.